**Q: Evals look great on Claude Opus 5.6, and I'm ready to adopt it. Any gotchas that test scores wouldn't reveal?**

Two checks apply, and they are the same for Claude Opus 5.6, Claude Fable 5.2, and Claude Mythos 5.2.

The first depends on your organization. If it has a zero data retention (ZDR) arrangement, check the data retention requirements of the specific model before you use it.

The second depends on your codebase. If you are moving existing code to the model, check Anthropic's migration guides for that model's breaking changes before you make the move.

An organization with a ZDR arrangement and existing code needs both checks, and it should repeat them for each of these models that it adopts, since each check concerns a particular model.